**Handover memo: latency of our research agent on the Claude API**

To the engineer taking over this agent, here is where the latency work stands.

**First priority: call count.** Every model call pays its own time to first token (TTFT, the wait before output starts), and in a multi-turn agent the number of calls is often the dominant term. Keep looking for ways to make fewer calls and to let calls overlap.

**Open question: a message thread.** A thread would let each call after the first send only its new messages. I have not adopted one, and two things need settling.

*Gaps.* A thread helps only when the time between calls is shorter than the thread lasts. That interval includes tool execution, and our crawling tool is slow. It also includes the user's pauses, and analysts sometimes step away before replying. Compare our real gaps with the thread's lifetime.

*Long histories.* Our sessions depend on context editing, which clears older content on the server. Context editing and compaction exist for the same long conversations that threads serve, and a thread can exclude a lever like these. If it excludes ours, treat this as a choice between alternatives: measure the agent with the thread, measure it with context editing, and compare.

Should you take the thread and use a substitute for context editing, remember that the substitute changes what the model reads. Our earlier recall results would no longer apply, so run recall on the eval again before shipping.